A tutoring platform's database holds the ID of a lesson-plan instruction pack for Claude. After the team stopped sending the old beta header, that pack vanished from listings, and fetching it by ID fails. A developer recalls clearing out all of its revisions months earlier.

The pack is an Agent Skill left empty. The `skills-2025-10-02` beta of the Skills API allowed deleting a Skill's only version. A Skill whose versions were all removed that way has no current version to return, so without the header `GET /v1/skills/{skill_id}` gives a 400 error and list responses leave the Skill out.

The Skill still exists. Uploading a version to it ends both symptoms. If the lesson-plan Skill is no longer wanted, the team can still delete it in its empty state.